**Prediction table: what will the effective settings row say?**

An administrator's saved choice and the setting that Claude enforces are two different things. The Claude Compliance API's effective organization settings endpoint reports the second. It resolves regulatory restrictions (HIPAA, for instance), feature-availability rules, organization-type defaults, and dependencies among features before it answers. Three rows make the dependency idea concrete.

| Situation in the organization | Row | What is reported |
|---|---|---|
| The allowlist is on and has one or more active ranges | `ip_allowlist_enabled` | `true` |
| The allowlist is on with no active range | `ip_allowlist_enabled` | Not `true` |
| The allowlist is off | `ip_allowlist_enabled` | Not `true` |
| Code execution is off | `code_execution_network_egress_enabled` | `false`, whatever was stored for egress |
| A SCIM mode is configured and directory sync is enabled | `sso_provisioning_mode` | The configured SCIM mode |
| A SCIM mode is configured and directory sync is disabled | `sso_provisioning_mode` | Not the configured SCIM mode |

SCIM stands for System for Cross-domain Identity Management, the mechanism through which groups are synced from an external identity provider.

Consider an administrator who turns code execution off on Monday and leaves the network egress option untouched. A read on Tuesday returns `false` for `code_execution_network_egress_enabled`, although nobody edited that option.

The response can't explain how it came to hold a value. It is computed at read time and nothing is snapshotted, so it answers only "what applies now?" To learn who made a change and at what time, turn to the Activity Feed, bearing in mind that it surfaces events for most of these settings and not for every one. A third question, how the organization currently fares against Anthropic's recommended security controls, belongs to Security posture in the Compliance API.